While wiring up a data-cleaning agent for a marketing dashboard, an engineer wonders which tools to register with the local process that answers the agent's calls. She is tempted to pass in everything, shell and file tools included. The agent runs on Claude Managed Agents in a `cloud` environment, and the process uses the SDK's session tool runner (Python, TypeScript and Go), which executes custom tool calls on the application's side.

Two rules settle the list. First, give the runner every custom tool that this client answers, such as her `lookup_campaign` and `save_report` tools. Second, on a cloud environment, never give it the agent toolset, the prebuilt `agent_toolset_20260401` that includes `bash`, `write` and `edit`. Anthropic already runs those on the session's container. If the runner had them too, the sandbox's commands would also run on her own machine.